**Our runbook for rolling back self-hosted Claude Managed Agents says "rename the databases, then bring the whole stack up." A teammate flagged that line as wrong. Is it?**

Your teammate is right. Once the restored database is swapped in, start the old release's server alone and leave the sandboxes stopped. That gives you time to correct the restored records, which reflect the moment of the backup, before the rest of the deployment runs. Starting the sandboxes is a later step, and it permanently deletes the `/workspace` files of sessions created since the backup.

Add a version check to the runbook as well. When the release that you're returning to is earlier than 0.16.0, switch to that release's earlier service and command names, starting with this server step and for every step after it.